An operations lead at a furniture startup has been asked to help the company's lawyer configure a launch-review tool. He wants a list of the basic company facts to collect in advance.

For Anthropic's product-legal plugin in the anthropics/claude-for-legal repository, the list sits under "What are we?" in Part 1 of the `cold-start-interview` skill. It asks what the company makes, who uses it, and whether it is consumer, B2B or both. It asks whether the company is in a regulated industry and, if so, which regimes apply. It covers any regulators "you're on a first-name basis with," active consent decrees and active investigations. If the product is international, it asks which countries matter most for legal calibration. The skill's reasoning is that product counsel is company-specific: a launch blocker at a fintech is an FYI at an ad-tech company.